**Testing Claude API code under Jest: `"node"` or `"jsdom"`**

A Jest test suite configured for the `"jsdom"` environment is, at this time, not a supported place to run Anthropic's TypeScript and JavaScript client for the Claude API. Tests that exercise the client belong in the `"node"` environment, on Jest 28 or a later version. This is the Jest support offered by the Anthropic SDK for TypeScript, the npm package `@anthropic-ai/sdk`.